Zoom Meeting SDK integrations generally rely on four inputs, according to the REST API skill of the Zoom plugin for Claude, a partner-built plugin in Anthropic's knowledge-work-plugins repository:

- `meetingNumber`, the meeting id
- a Meeting SDK signature, generated server-side
- `role`, where 0 means join and 1 means start
- the passcode, if the meeting requires one

The passcode is the one item on the list that the skill marks as conditional.